**Checking how long a Claude reset offer lasts**

To find out how long an offer to restore Claude usage remains valid, open Settings > Usage (claude.ai/settings/usage), where the expiry date appears if the offer has one. The deadline is the day and time stated on the offer itself, and an offer still unused at that point expires. The offer in question is the limit reset, which Anthropic gives occasionally to eligible plans.